Restricting a session-end script to HTTPS, HTTP and SSH remotes, without discarding a protocol list that the runner's environment already defines, takes one line of shell. In Claude Code self-hosted environments (Team and Enterprise plans, public beta), place it in the `post-session` hook before any git command. A non-empty existing list wins, and otherwise the three protocols become the limit. The variable that holds the list is `GIT_ALLOW_PROTOCOL`:

```bash
export GIT_ALLOW_PROTOCOL=${GIT_ALLOW_PROTOCOL:-https:http:ssh}
```